`code` and `cli` are the two keys under which a Claude apps gateway managed policy holds its Claude Code settings, such as a rule denying reads of `.env` files. `code` is recommended, and `cli` is the legacy key. Their contents are identical; the key only decides where the settings are enforced. Settings under `cli` apply in the terminal, the VS Code and JetBrains extensions, and the Agent SDK. Settings under `code` apply in those same places and can also cover Claude Desktop's Code tab. Using `code` requires Claude Code v2.1.296 or later on the gateway server.